**Q: We use a tool that isn't on the tax-season-organizer connector list. Are we stuck, or will Claude write an API integration for it?**

Neither. The tax-season-organizer skill in Anthropic's small-business plugin calls its named connectors "the tested paths, not a wall." If the owner wants the flow to use a tool that isn't connected or listed, the skill tells Claude to offer `build-connector`. That route checks the connector directory first and otherwise connects through Zapier. It never hand-builds against a raw API, so a custom integration written directly against the tool's API is off the table.

Once the connection exists, the tool joins the tax skill like any other optional connector. It also operates under the same approval gates as the rest.